**Q: What changes on the meeting record when Zoom says a meeting has begun or finished? I'm reading the dashboard example in the Zoom plugin for Claude.**

In that example (partner-built/zoom-plugin in anthropics/knowledge-work-plugins), the `meeting.started` webhook event sets the status to `'in_progress'` and saves `payload.object.start_time`. The `meeting.ended` event sets the status to `'ended'` and saves `payload.object.end_time` and `payload.object.duration`, which is in minutes.

```javascript
case 'meeting.started':
  meeting.status = 'in_progress';
  meeting.actual_start_time = payload.object.start_time;
  break;

case 'meeting.ended':
  meeting.status = 'ended';
  meeting.end_time = payload.object.end_time;
  meeting.actual_duration = payload.object.duration;
  break;
```

On the record, the start time is stored as `actual_start_time` and the duration as `actual_duration`.